**Keeping house rules after the conversation ends**

Over one long session, design manager Ayesha taught Claude how her team grades problems and how it sorts competitor patterns into ones to copy and ones to skip. She has started saving those instructions in a text file to paste in next time.

Claude Cowork offers a better home for them: a skill of her own, a saved version of the task that runs with her standards. After telling Claude her rules, such as the severity scale and the steal/avoid framing, Ayesha sends:

```
Make what we've done in this task so far into a skill called /heuristic-audit.
```

She should then review the skill, and save it if Claude hasn't already done so. It takes a few minutes of conversation, and from then on `/heuristic-audit` applies her standards when it runs.